**`putHeader` for `X-Api-Key` in the Java SDK**

`putHeader` on the `AnthropicOkHttpClient` builder sets a header by hand. In the Anthropic Java SDK release for Claude API version `2026-10-21`, the builder's `apiKey` method sends the key as `Authorization: Bearer <key>`. When a proxy or gateway reads `X-Api-Key`, call `putHeader("X-Api-Key", apiKey)` in place of `apiKey`.

```java
AnthropicClient client = AnthropicOkHttpClient.builder()
    .putHeader("X-Api-Key", apiKey)
    .build();
```